**Before I let it near a live account: the brand suitability check in the Automations.app DV360 plugin doesn't alter my targeting, correct?**

Correct, going by the plugin's own description. The skill in question is `dv360-brand-suitability`, one of 12 AI agent skills in the Display & Video 360 Skills - Automations.app plugin listed in the Claude marketplace. The listing states that it will "Audit DV360 brand suitability, inventory restrictions, exclusions and measurement coverage without changing targeting." So its described job is an audit of four areas in Google Display & Video 360 (DV360): brand suitability, restrictions on inventory, exclusions, and how far measurement coverage extends. Targeting is left as it was.